A logistics company's Claude Owner is drafting a notice about a new setting that keeps Claude from reading labeled files and email. Her question is who should receive it. A warehouse planner has a company Microsoft account and uses the Microsoft 365 connector, yet he was never added to the company's Claude organization.

The planner belongs on the list. Once an Owner turns on sensitivity label blocking, a best-effort filter on the Claude Enterprise plan based on Microsoft Purview labels, it applies to everyone who uses the Microsoft 365 connector with an account from the organization's Microsoft tenant. Anthropic says this includes people outside the Claude organization. For the connector, the reach follows the Microsoft account and its tenant, so her notice should go to all connector users with company Microsoft accounts, whether or not they are Claude organization members.